The claude-quickstarts OpenShell demo for Claude Managed Agents has five prerequisites. It needs Docker 28 or later, `jq` 1.6 or later, and the `ant` CLI 2.0 or later. It also needs authentication, either by running `ant auth login` once or by exporting `ANTHROPIC_API_KEY` in the shell, and it needs NVIDIA OpenShell itself. The CLI and the login are obtained like this:

```sh
brew install anthropics/tap/ant
ant auth login
```